In a long research pipeline on the Claude Messages API, the executor model may consult the advisor model repeatedly, and the advisor's transcript isn't cached between those calls by default. Turning caching on requires no breakpoints from you, in contrast to `cache_control` on content blocks: you switch it on, pick a `ttl` of `"5m"` or `"1h"`, and the server chooses the cache boundaries. That switch is the `caching` parameter of the beta advisor tool, and `null` leaves it off. In Python SDK form:

```python
advisor = {
    "type": "advisor_20260301",
    "name": "advisor",
    "model": "claude-opus-5-6",
    "caching": {"type": "ephemeral", "ttl": "1h"},
}
```